**Q: Claude Fable 5.1, default effort, no advisor. Chartography score? Any oddities in the runs?**

At its default effort, `high`, Claude Fable 5.1 alone scored 82, 79 and 79 on the Chartography chart-reading benchmark, a mean of 80.0. Anthropic ran those three runs on Claude Managed Agents on October 7, 2026, with the same implementation and platform settings as its Claude Opus 5.5 runs, so that the two could be compared.

The oddities belong to the earlier Fable 5.1 runs of August 24, 2026, which used the platform's launch serving settings with two runs per setting. In those, six attempts hit the 15-minute session cap and scored 0, and two charts per run were answered by Claude Opus 5 after a safety refusal.